The eligibility check for Enterprise Frontier Safeguards (EFS) matches a customer against Anthropic's eligibility list, and the platform performs it on its own systems. There are two ways to run it. The platform can use the matching script from its Anthropic account team, or it can take the rules in the script's instructions and apply them with its own tools. Either way, Anthropic receives neither the platform's customer list nor any customer's name from the check.